**Adding a service account to a workspace and listing the ones it has**

Given a workspace ID, TypeScript code can check which service accounts the workspace holds or attach another one. The check is a GET on `/v1/organizations/workspaces/{workspace_id}/service_accounts` and comes back as `BetaServiceAccountWorkspaceMembersPageCursor`. Attaching is a POST on that path and comes back as `BetaServiceAccountWorkspaceMember`. The Anthropic TypeScript SDK names these beta calls `list` and `add` and places them on `client.beta.organization.workspaces.serviceAccounts`.

```ts
// BetaServiceAccountWorkspaceMembersPageCursor
client.beta.organization.workspaces.serviceAccounts.list(workspaceID, { ...params })
// BetaServiceAccountWorkspaceMember
client.beta.organization.workspaces.serviceAccounts.add(workspaceID, { ...params })
```